**Q: My cost-per-case numbers from testing different Claude models and effort levels look higher than I expected for production. I do have prompt caching on. What gives?**

Readings from a walk across model × effort combinations are cache-cold. You can't count on one combination reusing another's prompt cache, for two reasons: the cache is per-model, and on the Messages API the top-level effort setting shapes the rendered prompt. Production cost will therefore be cheaper than your walk cost by the cache rate. You have two fixes. Warm each combination's cache before measuring it, or annotate the readings as cache-cold so nobody quotes them as production figures. To see whether a run was served from cache, check that `cache_read_input_tokens` is nonzero in the responses.